`tool_addition` is a block, in beta `mid-conversation-tool-changes-2026-07-01`, that announces a tool to a running Claude conversation. It matters when a file-reading tool is needed for an untrusted file, because adding a tool to `tools` is otherwise an edit. Append the tool with `defer_loading: true` and announce it with the block. A non-deferred tool must already be in `tools`. Without one, move the file's text, delete all earlier thinking blocks, and add a regular tool in that same request.

```http
anthropic-beta: mid-conversation-tool-changes-2026-07-01
```